Two million input tokens and 400,000 output tokens per minute is one Claude API allowance, and the request count that goes with it depends on the model. Claude Opus 5.6/5.5, Sonnet 5.6/5.5, and Haiku 5.5 pair it with 4,000 requests per minute, whereas Opus 5, Opus 4.x, Sonnet 5, Sonnet 4.6, and Haiku 4.5 pair it with 1,000. Claude Fable 5.2 and the Fable 5.1/Fable 5 group each allow 4,000 requests with 500,000 input and 100,000 output tokens. These are the standard limits of the Start usage tier.